The main client instance and the meeting instance are the two copies of a Zoom App that can run simultaneously, according to the Zoom Apps SDK reference in the partner-built Zoom plugin (Anthropic's knowledge-work-plugins repository). The main client instance has the running context `inMainClient` and is always available. The meeting instance has the running context `inMeeting` and is created when the user opens the app in a meeting.